**Mentioning a user or linking a page in a Confluence body**

A user mention in Confluence is written as a link around an account ID: `<ac:link><ri:user ri:account-id="ACCOUNT_ID"/></ac:link>`. Swapping the inner element for `<ri:page ri:content-title="Other Page" ri:space-key="ENG"/>` links to another page, and `<ri:attachment ri:filename="diagram.png"/>` links to an attached file. Putting that attachment element inside `<ac:image ac:width="600">` displays it as an inline image. Ordinary headings, paragraphs and lists need only HTML tags. The confluence plugin's API reference in Anthropic's claude-tag-plugins repository describes this markup, XHTML plus `ac:` and `ri:` elements, as Confluence storage format.